**Why Claude rather than another LLM for support chat?**

Two of Anthropic's stated considerations concern the conversation itself. Pick Claude if natural, nuanced dialogue is a priority: its language understanding allows context-aware conversations that feel more human-like than chats with other LLMs. Pick it also if customers often bring complex, open-ended queries. Claude can cover a wide range of topics and inquiries without producing scripted responses, and you do not need extensive programming of the permutations of what a user might say. A third consideration is scalable multilingual support, since Claude can converse in over 200 languages.